**Q: Focus is in the band above the Claude Code prompt. Which keys operate the controls?**

In that band, the strip where mods draw buttons, input fields and selects, Tab (`abovePrompt:next`) focuses the next control and Shift+Tab (`abovePrompt:previous`) focuses the previous one.

Enter runs `abovePrompt:press`, and its effect follows the focused control: it presses a button, submits an input field, or picks the highlighted option in a select. Inside a focused select, Down (`abovePrompt:highlightNext`) highlights the next option and Up (`abovePrompt:highlightPrevious`) highlights the previous one.

When you're done, Escape runs `abovePrompt:leave` and returns keyboard focus to the prompt. These are the default keys, and each action applies in the keybinding context of whatever has focus in the band or a pane.